Compared with the Sonnet 5 family, Claude Opus 5.6 is the more expensive model. Its input price and its output price are both higher than those of Claude Sonnet 5 (`claude-sonnet-5`), Claude Sonnet 5.5 (`claude-sonnet-5-5`) and Claude Sonnet 5.6 (`claude-sonnet-5-6`). All three are supported starting points for migrating Messages API code to `claude-opus-5-6`, and the price relationship is the same for each.